**A numeric summary without opening the results file**

Finding out whether a content moderation batch had any errors or expirations does not require reading each result. The batch object from the Claude Message Batches API already carries one number for requests still processing and one number for each of the four result types, `succeeded`, `errored`, `canceled` and `expired`. These numbers live in `request_counts`, printed here with the Python SDK:

```python
import anthropic

client = anthropic.Anthropic()
message_batch = client.messages.batches.retrieve("msgbatch_01HkcTjaV5uDC8jWR4ZsDV8d")
print(message_batch.request_counts)
```